**Two ways to trigger, one kind of record: deployment runs in Claude Managed Agents**

Recurring agent work in Claude Managed Agents, a beta API that uses the header `anthropic-beta: managed-agents-2026-04-01`, is handled by scheduled deployments. A deployment runs an agent on a recurring cron schedule, and each firing creates a session. Deployment IDs begin with `depl_`.

The schedule is only one of two ways to trigger a deployment. The other is the RunDeployment operation, `POST /v1/deployments/{deployment_id}/run`, which starts a run immediately. A run started this way is marked with `trigger_context.type: "manual"`.

Both paths leave the same kind of trace. Each trigger attempt, whether scheduled or manual, writes one `deployment_run` record, and these records have IDs beginning with `drun_`. Records correspond to attempts, so a failed trigger is recorded too. The record carries one of two outcomes:

- the `session_id` of the session that was created, or
- an `error.type`, for example `environment_archived_error`, `agent_archived_error`, `vault_not_found_error` or `session_rate_limited_error`.

Those four error types are examples, so code that reads `error.type` should also handle values that it does not recognize.

The two paths differ when a deployment is paused. PauseDeployment suppresses the scheduled triggers, but manual runs remain allowed, and RunDeployment works during the pause. A `drun_` record with `trigger_context.type: "manual"` can therefore appear for a `depl_` deployment whose schedule is suspended.